Only one of Lena's projects, a seating planner for a community theater, needs an interactive interface on a Model Context Protocol (MCP) server. She wants Claude Code to have the relevant know-how in that project and nowhere else.

Claude Code supports installing the `create-mcp-app` skill for a single project. The skill is a folder of instructions and resources for creating MCP Apps, which are interactive UI applications built on MCP tools and resources. Instead of the global `~/.claude/skills/`, she copies it to `.claude/skills/` in the project directory, after cloning `https://github.com/modelcontextprotocol/ext-apps.git`. On macOS or Linux:

```bash
mkdir -p .claude/skills && cp -r ext-apps/plugins/mcp-apps/skills/create-mcp-app .claude/skills/create-mcp-app
```

The Windows PowerShell equivalent is:

```powershell
New-Item -ItemType Directory -Force -Path .claude\skills | Out-Null; Copy-Item -Recurse ext-apps\plugins\mcp-apps\skills\create-mcp-app .claude\skills\create-mcp-app
```